The `effort` option of the Claude Agent SDK (Python and TypeScript), which sets how much reasoning Claude applies, has five levels:

| Level | Behavior | Good for |
| :- | :- | :- |
| `"low"` | Minimal reasoning, fast responses | File lookups, listing directories |
| `"medium"` | Balanced reasoning | Routine edits, standard tasks |
| `"high"` | Thorough analysis | Refactors, debugging |
| `"xhigh"` | Extended reasoning depth | Coding and agentic tasks, on the models that support this level |
| `"max"` | Maximum reasoning depth | Multi-step problems requiring deep analysis |

The parameter as a whole is not supported by every model.